# Annotated timeline: an overnight research session hits its cap

This timeline follows a Claude Managed Agents session (beta, header `managed-agents-2026-04-01`) with a $2 budget on list cost, meaning consumption priced at public list rates. The session has open workflow runs.

**02:14.** A `session.usage` event arrives on the stream, directly followed by `session.status_idle` with `budget_reached`. The platform sends this cumulative snapshot right before any idle, and it also lands in the events list. It contains token totals, `list_cost`, `active_seconds`, `server_tool_use` counts and, because this session has one, the `budget`.

**02:15.** The snapshot shows `web_search_requests` at 40 and `web_fetch_requests` at `0`. The searches are priced into list cost per request. The zero is normal, as web fetch requests are unmetered and have no per-request charge.

**07:30.** An engineer sends `user.interrupt`, hoping to shake the session loose. All threads are already paused at the cap, so the event is accepted, stops no thread and never appears in the event list. An interrupt can pause open workflow runs, though, and here it pauses one.

**07:35.** The engineer raises the cap to $5 with the Python SDK. The amount is a string of cents:

```python
updated_session = client.beta.sessions.update(
    session.id,
    budget={
        "type": "limit",
        "max_list_cost": {"amount": "500", "currency": "USD"},
    },
)
print(updated_session.budget.max_list_cost.amount)  # 500
```

**07:35.** Runs that the budget paused each get `workflow_run.status_running`. The run paused by the interrupt gets no such event and remains paused.

**07:40.** With the budget already changed, the engineer sends a `user.message` asking the agent to continue its runs, which is the second step that an interrupt-paused run requires.